**The legal-response skill in Anthropic's Legal Productivity Plugin**

Anthropic's GitHub repository anthropics/knowledge-work-plugins contains the Legal Productivity Plugin, a plugin for in-house legal teams. One of its skills, legal-response, produces a reply to a common legal inquiry from configured templates and carries built-in escalation checks for situations in which a templated reply should not be used. It is invoked like this:

```
/legal-response [inquiry-type]
```

The argument names the kind of inquiry. The common types are:

| Argument | Inquiry |
|---|---|
| `dsr` or `data-subject-request` | Data subject access, deletion or correction requests |
| `hold` or `discovery-hold` | Litigation hold notices |
| `vendor` or `vendor-question` | Vendor legal questions |
| `nda` or `nda-request` | NDA requests from business teams |
| `privacy` or `privacy-inquiry` | Privacy-related questions |
| `subpoena` | Subpoena or legal process responses |
| `insurance` | Insurance claim notifications |
| `custom` | A custom template |

Identifying the type is the first step of the workflow. When the argument is missing or ambiguous, the skill tells Claude to display the available categories and ask the user which kind of response is needed.

The second step is finding a template. Claude is directed to local settings, for example `legal.local.md` or a templates directory. If templates are configured, Claude is to load the one matching the inquiry type and identify the variables it requires, such as recipient name, dates and specific details. If none are configured, Claude is to say so, offer help with creating a template, and supply a reasonable default response structure for that type.

The skill states its own limit: it assists with legal workflows but does not provide legal advice. Qualified legal professionals should review generated responses before they are sent, especially for regulated communications.